A job seeker deciding whether one particular role is worth an application can paste its description or posting link and ask whether to apply. In Recruiter BFF, a plugin in the Claude marketplace, the reply is a score reflecting both the person's background and what they are looking for, along with a direct answer of apply or skip. The skill responsible is evaluate-role.